**Claude in Chrome in auto mode, Claude Code 2.1.275**

Claude in Chrome changed its auto mode behavior in Claude Code 2.1.275. For calls that the classifier has approved, it now skips the extension's per-site check, as bypass mode does. The change fixed an error in which `browser_batch` reported "Permission denied" after a redirect.